`hipaa-default` is a Claude Code mod meant for an organization under HIPAA. A mod is a Claude Code plugin whose behaviour lives in a hooks module. A call that a mod makes itself, and a call that a settings hook makes, are their author's code, and Claude Code does not hold them to the rules it holds the model to. The `hipaa-default` mod holds those calls to whatever an administrator blocked or denied, unless the code is the organization's own.